Yuki coordinates a software rollout at an insurance brokerage that obtained Claude through AWS Marketplace. Training sessions cannot be scheduled until the initial setup is finished, and so far she has been messaging the cloud team every morning to ask.

A script can check for her. Anthropic's Compliance API activity feed includes the `managed_organization_setup_completed` type, which records that setup of a managed (AWS Marketplace) organization was completed:

```
GET /v1/compliance/activities?activity_types[]=managed_organization_setup_completed
```

The returned `ManagedOrganizationSetupCompleted` object has a required `actor`, an optional `created_at`, and optional, nullable `organization_id` and `organization_uuid` fields. This type concerns AWS Marketplace organizations and is distinct from `marketplace_created`, which records an admin creating an organization marketplace. The script should page until `has_more` is `false` before concluding that no record exists.